**When `clear_at` is treated as an unknown input**

A request can use a valid turn-scoped system message and still fail with `messages.3.clear_at: Extra inputs are not permitted`. The cause is a missing beta opt-in. In the Python SDK for the Claude API, pass it through `betas`:

```python
response = client.beta.messages.create(
    model="claude-opus-5-6",
    max_tokens=4096,
    messages=messages,
    betas=["mid-conversation-system-clear-at-2026-08-21"],
)
```

Over HTTP, the value goes in the `anthropic-beta` header. Callers of InvokeModel on Amazon Bedrock (`bedrock-runtime`) put it in the body, inside the `anthropic_beta` array. In each case the value is `mid-conversation-system-clear-at-2026-08-21`.